**Q: Claude via Microsoft Foundry: does Anthropic know which Azure account a request came from?**

Yes. With every call to Claude through Microsoft Foundry, Microsoft passes Anthropic identifiers for the caller's Azure account. Those identifiers include three things:

- the Azure tenant
- the Azure subscription
- the Foundry resource that the call went to

This happens on each call, and it applies under both of Foundry's hosting options for Claude, Hosted on Azure and Hosted on Anthropic. Choosing Hosted on Azure therefore doesn't keep the tenant, subscription and resource identifiers from reaching Anthropic.